**Should `.auto_pager()` come before or after `.await` on a `list()` call? (Rust, Anthropic SDK.)**

Neither: it takes the place of that `.await`. Anthropic's beta Rust SDK for the Claude API gives you two ways to finish a `list()` call. Awaiting it returns a single page of results and nothing more. Ending it with `.auto_pager()` instead hands pagination to the SDK, which fetches all the pages as you loop on `try_next().await?`.

So the awaiting moves from the `list()` call into the loop. Pick the plain `.await` form when one page is enough for the job, and pick `.auto_pager()` when your code has to see the full set of results.